**`redacted_at` on a memory version (Amazon Bedrock)**

`redacted_at` is the field that tells whether a memory version was redacted. It belongs to the `BetaManagedAgentsBedrockMemoryVersion` object, which the beta Claude API on Amazon Bedrock uses for one entry in a memory's history. Checking this field matters because retrieving a redacted version still succeeds, returning `null` for `content`, `path`, `content_size_bytes`, and `content_sha256`.